**`anthropic.types.beta` for a Python async-tools loop**

`anthropic.types.beta` provides the types a Python async-tools loop uses after it moves to `client.beta.messages.create` on the Claude Messages API. Async tools answer slow calls with a running result first. Each type gains a `Beta` prefix: `ToolUnionParam`, `MessageParam`, `ToolResultBlockParam` and `ContentBlock` from `anthropic.types` give way to the four imported below.

```python
from anthropic.types.beta import (
    BetaContentBlock,
    BetaMessageParam,
    BetaToolResultBlockParam,
    BetaToolUnionParam,
)
```